**Which webhook method gives me the event?**

*I tried `verify_signature` in the Anthropic Rust SDK and got no event back. What should I be calling?*

That result is expected, because `verify_signature(payload, headers)` returns `()`, Rust's unit type. The beta client `client.beta().webhooks()` has four methods, and the other three return a `BetaWebhookEvent`:

| Method | Returns |
| --- | --- |
| `verify(payload, headers)` | `BetaWebhookEvent` |
| `unwrap(payload, headers)` | `BetaWebhookEvent` |
| `verify_signature(payload, headers)` | `()` |
| `parse_unverified(payload)` | `BetaWebhookEvent` |

`parse_unverified` is the only one that takes the payload alone, with no headers argument. None of the four webhook methods has an API endpoint listed for it.